**Error for an organization that may use customer-managed encryption keys**

When an organization may use customer-managed encryption keys (CMEK) and makes a request that is not supported in that situation, the Claude API's Beta reference specifies an HTTP 400 error. The `details` object for this case has the type `BetaCMEKNotRuledOutErrorDetails`. The code that marks the error is `cmek_not_ruled_out`, and the details object holds it in its own field:

```
error_code: "cmek_not_ruled_out"
```